**Why a long Claude Sonnet 5.5 turn can look silent**

A chat interface may show no output for a long stretch while Claude Sonnet 5.5 works through many tool calls, even though the model is writing notes for the user. The gap is most noticeable in products where someone follows the work in real time. One cause is a client that displays only `text` blocks. Notes longer than a sentence or two come back as progress-update `thinking` blocks, and under the default `thinking.display` those blocks contain no text.